A memory store named "User Preferences" shows up at `/mnt/memory/user-preferences/` inside a self-hosted Claude Managed Agents sandbox, exactly where a cloud session would find it. The agent learns of that location from the session's system prompt. The files get there because the self-hosted worker, the process you run, downloads each attached store upon claiming the work item. This destination directory is the store's `mount_path`, which Java and PHP spell `mountPath` and C# and Go spell `MountPath`. The feature is in beta.